**"Disabled by your organization" in the environment selector**

**Disabled by your organization** is the tooltip Claude Desktop's Code tab shows when the entry for your computer is grayed out in the environment selector, the control for choosing where Claude runs. It means your administrator has turned off local sessions, which are the sessions that run on your own machine. On Windows, the WSL entry is grayed out the same way, and its availability on managed devices is governed separately.